A support-ticket router built on Claude has eval cases with slashes in their names. The developer copied his list of held-back cases from the original spreadsheet, and now several of them match no result row, because his runner rewrote the names to make valid file paths.

The `/claude-api hillclimb` workflow in Claude's `claude-api` skill avoids this mismatch with a recording rule. The IDs of the split, such as train (cases read to propose changes) and test (cases scored but never read), go into `_state.json` exactly as they appear in the `prompt_id` field of `baseline/results.jsonl`, the results of the unmodified app. A runner that sanitizes ids for file paths keys its rows on the sanitized form, so he copies from that file instead of the spreadsheet. He fixes the split once and does not change it.